**`caption-message` (Zoom Video SDK for Web)**

`caption-message` delivers live transcription text in the Zoom Video SDK for Web. Its payload holds `text`, `displayName`, `done` and `userId`. The `done` flag separates two kinds of result: `done=false` marks a partial, or interim, result, and `done=true` marks the final one. The Zoom plugin's event-handling guide passes every payload to an `updateTranscription` function:

```javascript
client.on('caption-message', (payload) => {
  const { text, displayName, done, userId } = payload;
  
  // done=false means partial/interim result
  // done=true means final result
  updateTranscription(payload);
});
```